# Sorting sessions at the end of an investigation: a checklist (Python SDK)

After examining a paused agent on a self-hosted Claude Managed Agents server, an administrator has sessions in several states. This checklist orders the work on their `/workspace` volumes.

**First, the volumes that the pause doesn't cover**

- [ ] Identify terminated, archived, and deleted sessions. Their volumes can vanish at any time, pause or no pause.
- [ ] Identify each coordinator, an agent that runs this one as a subagent, that was left unpaused. It has no protection from this pause.

**Next, copy what is needed**

- [ ] Choose a source: the container or pod while it runs, or the volume mounted read-only.
- [ ] Copy with `tar` or another tool that doesn't follow symbolic links.
- [ ] Read the copy's output and confirm that it shows no error.
- [ ] Run `tar -tf` on the archive and compare the list with the files you expect.
- [ ] Extract into a folder that holds nothing else.

**Last, the idle sessions that will continue**

- [ ] Confirm that the agent's status is `paused`.
- [ ] With administrator rights, and just ahead of the unpause request, reset idle time with the Python SDK:

```python
client = Anthropic()

for session in client.beta.sessions.list(
    agent_id="agent_local_011CYm1BLqPXpQRk5khsSXrs", statuses=["idle"]
):
    print(session.id, client.beta.sessions.update(session.id).updated_at)
```

The `list` call selects the idle sessions of one agent. The `update` call takes the session ID and nothing more, and each printed line pairs an ID with the returned `updated_at`. The unpause itself is an HTTP request, because the SDK has no method for it.